To see how commands, agents and skills fit together in one well-structured Claude Code plugin, a plugin author can read the worked example in `plugins/plugin-dev/skills/plugin-structure/examples/standard-plugin.md`. The file lives in the anthropics/claude-plugins-official repository on GitHub, inside the plugin-dev plugin's plugin-structure skill, and carries the title "Standard Plugin Example". The sample plugin that it walks through is named `code-quality`.